**Design note: authorization server changes for sign-in with Claude**

*Scope.* This note covers what the authorization server of a remote MCP connector does once it offers Claude as a sign-in option. The option is in beta and requires a Verified listing in the Connectors Directory.

*Detecting the choice.* Claude sends the server an authorization request that asks for access to the person's account. When the person selected **Continue with Claude** in Claude's **How do you want to sign in?** dialog box, that request carries one additional parameter:

```
idp_hint=claude
```

*Optional first page.* At this point the server can display a page of its own, such as a "Continue with Claude" page, ahead of Claude's approval page. It is not required. Its purpose is to let people see the developer's site first.

*Learning who the person is.* The server next sends its own sign-in request to `auth.claude.com`. This is an authorization code flow with PKCE. The person approves the request there, a code comes back, and the server exchanges that code for a signed ID token.

*Resolving the account.* Using the ID token, the server finds the person's existing account or creates one. It then shows its permission screen.

*Finishing Claude's request.* Once the person allows access, the server completes Claude's original request as usual by returning an authorization code to Claude.

Two different codes are involved. The first is returned from the sign-in at `auth.claude.com`, and the server trades it for the ID token. The second is the server's own authorization code, and that is the one Claude receives.